**Connecting a toolchain to Claude Code**

An engineering toolchain often spans build pipelines, a version control system and observability platforms for monitoring. All three categories can be integrated with Claude Code. Pipelines are served by its GitHub Actions integration and version control by its support for git. To connect Claude Code to various platforms, the mechanism is an MCP server, where MCP stands for the open standard Model Context Protocol.